A backend developer connects Claude Code to an internal tool server and uses a small script to generate a token for each connection. The connection now shows as failed, and no browser sign-in appears as a backup:

```text
Server rejected the Authorization header minted by the configured headersHelper (HTTP 401). Check that the helper command returns a valid credential for this MCP endpoint — OAuth fallback is disabled when the helper supplies Authorization.
```

The script is the server's `headersHelper`, the command that supplies request headers for an MCP (Model Context Protocol) server. Claude Code prints this error when the helper provides the `Authorization` header and the server answers the connection with HTTP 401 or 403. Since the helper owns `Authorization`, Claude Code does not fall back to OAuth for that server. The credential the helper prints is what needs fixing; afterward he selects the server in `/mcp` and chooses **Reconnect**.